**Q: I inherited an MCP tunnel in our Claude Enterprise organization. How can I tell whether it's one of the early preview ones, and does it matter?**

Look at the tunnel's page in claude.ai. A research preview tunnel shows a **Beta** badge or **Beta token**, or its page has no **Connect tokens** section. Any one of those signs identifies it.

The distinction matters for maintenance. If you have a research preview tunnel, read the guide called "Upgrading from research preview" before you start on expiry tracking or renewal of the tunnel's tokens and certificates. One situation overrides that order: when a tunnel credential has leaked, respond to the leak before anything else, even on a research preview tunnel.